The org-planning skill in the human-resources plugin of anthropics/knowledge-work-plugins specifies what Claude should deliver. It calls for three kinds of output: org charts, which are text-based; headcount plans with cost modeling; and sequenced hiring roadmaps. The skill also instructs Claude to flag structural issues, and it names single points of failure and excessive management overhead as examples of such issues.